**When I open a new matter in employment-legal, what categories can I file it under? I have a leave question and a possible move into a new country.**

Both fit listed categories. The intake interview that `/employment-legal:matter-workspace new <slug>` runs, in the employment-legal plugin of Anthropic's claude-for-legal repository, includes a matter type question. For employment-legal it lists nine types:

```
hire | termination | investigation | leave | accommodation | classification | country expansion | policy project | other
```

Your leave question matches leave, and the move abroad matches country expansion. Anything outside the eight named categories can go under other. The matter-workspace skill also tells Claude to read the plugin's practice profile for typical categories at this step.